Asked to open a luthier's price page, a guitar-repair quoting agent reports `url_not_allowed`. Asked to search for the same luthier, it shows no error but never lists the site. The agent has no domain lists of its own, so the mismatch looks like two bugs.

A single setting can explain both. In Claude Managed Agents (beta header `managed-agents-2026-04-01`), a cloud environment with `limited` networking applies its `allowed_hosts` list to the web tools at runtime, and the tools react differently. A `web_fetch` call for a URL whose host is not matched returns the error result `url_not_allowed`. `web_search` simply leaves out results from unmatched hosts.

To let the site through, add its host to `allowed_hosts`. Such an entry matches one exact host unless it starts with `*.`, so `example.com` would not match `shop.example.com`, while `*.example.com` would.